**The controller who only needs billing**

Greg, the Primary Owner of his company's Claude Enterprise organization, keeps getting billing questions from the financial controller. The controller never uses Claude for her own work, and making her an Owner would hand over far more than she needs.

An admin delegation role solves this. It is a custom role that passes on part of the administration without granting the Owner role. Admin permissions and user capabilities are independent: a role with admin permissions needs no user capabilities, and a role with user capabilities needs no admin permissions.

Greg can create a "Finance" role that grants Billing access with no chat or Claude Code capability. The two kinds of access can also be mixed, as in an "Engineering Lead" role that grants Claude Code plus Analytics view access.